The recipe team at a meal-kit company upgraded its long-running Claude project. Since then, the cost widget that tracks that one project shows much less than expected, although the team is as busy as ever.

Upgrading a classic project, the kind that bundles chats, creates a project with its own ID that starts with `chan_`. The classic project keeps its `claude_proj_` ID. The usage and cost analytics API (beta header `analytics-usage-cost-2026-08-24`) can therefore list the project under both IDs, and the widget filters on only the old one.

The `claude_project_ids` filter needs one entry per ID:

```
claude_project_ids[]=claude_proj_...&claude_project_ids[]=chan_...
```

With cURL, the `-g` option sends the brackets as written. A report that uses `group_by[]=claude_project_id` can likewise show the team under two IDs, which the widget should add together.